**Q: I'm building an app and want what Claude Code does to be part of it. Is shelling out to the CLI my only option?**

No. The Agent SDK is a library that embeds Claude Code in your own TypeScript or Python application. It is the same engine as the Claude Code CLI, made callable from inside your product.

Choose the Agent SDK when the work belongs in that product. For other situations there are other tools: cloud scheduled tasks (a research preview) are the default for repeat work and run on Anthropic's infrastructure, while headless mode with `claude -p` suits a job that needs your pipeline and data piped through a script.